**Matching an MCP tool result to its call in a Managed Agents session**

To pair the outcome of an MCP tool execution with the call that produced it in Claude Managed Agents (beta), take `mcp_tool_use_id` from the `agent.mcp_tool_result` event and find the event with that `id`.

```json
{
  "type": "agent.mcp_tool_result",
  "id": "RESULT_EVENT_ID",
  "mcp_tool_use_id": "USE_EVENT_ID",
  "processed_at": "2026-01-15T10:00:02Z"
}
```

The matching event records the invocation: which server provided the tool (`mcp_server_name`), which tool was used (`name`), its `input` and, optionally, `evaluated_permission`. Its type is `agent.mcp_tool_use`.